An event-registration bot struggles with a signup form. Choosing a country means opening a dropdown and hunting through the list, and clicking the newsletter checkbox flips it the wrong way when it was already ticked.

The `form_input` member of Claude Platform's browser use tool (`browser_toolset_20260801`) sets a form element's value directly, so the call states the desired value instead of simulating clicks. It takes two required inputs and an optional `tab_id`:

- `target` is a `RefTarget`, a reference to an element. A coordinate doesn't work here.
- `value` is a `string`, `number`, or `boolean`.

For the checkbox, `value` is a `boolean`, such as `false`. For the country select, it is either the option's value or its visible text. References such as `[ref_2]` come from `read_page` or `find`.

The developer's executor applies the value in its own browser, so its handler needs to accept all three value types.